Four repositories under the `zoom` owner serve as external validation for the Rivet material in the Zoom plugin for Claude. They are `zoom/rivet-javascript`, `zoom/rivet-javascript-sample`, `zoom/Rivet-Server-Sample` and `zoom/isv-rivet-starter`. This list appears in `partner-built/zoom-plugin/skills/rivet-sdk/references/source-map.md` in Anthropic's knowledge-work-plugins GitHub repository, which is the source map of the plugin's rivet-sdk skill.